A developer who has already uploaded a spreadsheet or a document to Anthropic's storage and wants an agent to work with it has two routes. The file can be mounted in the sandbox that belongs to the session, or its `file_id` can be named in a `user.message` event. These are the ways Claude Managed Agents consumes files from the Files API.